Finishing Google's enrollment steps and configuring buckets still leaves a project outside Enterprise Frontier Safeguards (EFS), which is in beta. On Claude Models on Google Cloud (Google managed), an organization that wants the Cyber Verification Program with EFS on Google Cloud's Agent Platform has to opt the project in explicitly, after its buckets are set up. The Anthropic account team supplies the setup guide for both the buckets and the opt-in.